On a shared build machine, Priya's shell profile still exports an Anthropic key and a custom endpoint left over from an older project. Before running a new script that reaches Claude through Google Cloud, she wonders whether those leftover settings will be picked up, and she is about to write a wrapper that clears them.

Her script uses `AnthropicGoogleCloud` from the Anthropic Python SDK, so the wrapper can be skipped. That client never reads `ANTHROPIC_API_KEY`, `ANTHROPIC_AUTH_TOKEN` or `ANTHROPIC_BASE_URL`. It authenticates with Google credentials only.

The same rule means that setting `ANTHROPIC_API_KEY` will not log this client in. Priya supplies a `token_provider`, a `google.auth` Credentials object, or Application Default Credentials, for example by running `gcloud auth application-default login`. To point the client at another URL, she uses the `base_url` argument or `ANTHROPIC_GOOGLE_CLOUD_BASE_URL`.